**Custom tags for agent UI**

Custom tags are markup that a model is prompted to emit and a client then parses, and teams sometimes start with them because most commerce agent responses are UI components (a product carousel, an itinerary, a seat map, a chart) rather than prose. Anthropic's commerce agents guide of September 2, 2026 says the approach stops working as the surface grows. The model is less well trained on custom markup than on tool calls, so reliability drops with nested components. Tag definitions in the system prompt bloat context and risk regressions. Past conversations are stored in a format only the custom parser can read.